A computational scientist has finished checking thirty designed protein binders and needs to hand the results to colleagues who track every design in their own spreadsheet. Loose notes would be hard to review and harder to match to the right rows.

The binder-gauntlet skill in the anthropics/life-sciences repository, a set of validation and developability checks for designed binders, defines two deliverables in Part C (Reporting). It tells Claude to write a markdown dossier that covers nine topics, from binding evidence to what was not checked, following the template `references/dossier-template.md`. It also asks for one per-design CSV keyed by the binder sequence. The sequence is the key so that the rows can be joined to whatever table lists the designs, which here means the colleagues' spreadsheet.